A team lead at a payroll software vendor had just gotten Claude Cowork for eight reps and did not know what to set up first. Travis Bryant, Head of US Mid-Market GTM at Anthropic, gives sales teams this first recommendation: put prep on a schedule. Scheduled tasks run themselves, so he does not have to remember the small daily tasks that collectively take a fair bit of time. He also advises encoding the team's required format into the skill. His own forecast lands in the exact layout his leadership reads, so his Monday time goes to commentary instead of formatting. For a starting point, Bryant names Anthropic's Sales plugin, which ships with baseline skills, including the call prep one. Those skills are meant to be customized to match how a team actually works.